# Help-desk reply: two missing controls on the Data retention page

**Request:** "I'm an Organization Admin on Claude Platform, adding our Azure Key Vault key for customer-managed encryption keys (CMEK). First I couldn't see **Encryption keys** anywhere. A colleague got the key added and verified, but now the workspace shows no **Encryption key** setting either. Our organization has legacy zero data retention."

**Reply:** These are separate issues on the same Claude Console page.

For the first, open `https://platform.claude.com/data-controls/retention#encryption-keys`. When the **Encryption keys** section is absent, use the dropdown menu at the top and select **Organization**.

The second comes from legacy zero data retention (Legacy ZDR), which adds two actions to the attach procedure. With them included, the sequence is:

1. Pick the workspace from the dropdown menu at the top of the Data retention page.
2. Select **Standard data retention**. This is the first Legacy ZDR action, and it brings up **Encryption key**.
3. Choose the key under **Encryption key** and click **Save**.
4. Click **Accept** on the data retention terms, which is the second Legacy ZDR action.
5. Select the checkbox stating that you have read the CMEK documentation, and click **Confirm**.

Success shows as **Workspace settings updated.** After the key takes effect, Anthropic's calls to it show up in your cloud provider's audit log.

Please confirm the workspace and the key with your team before you begin. An attached key can't be taken off the workspace or swapped for another one. Make sure your Azure administrators also know that if the key is deleted, Anthropic has no way to recover the data it protects.